**Q: Together AI comes back empty in my funding digest. What's the fix?**

A brand name may not match the legal entity name that S&P Global's identifier system resolves to. For empty results on a known company, the funding-digest skill in the partner-built S&P Global plugin (anthropics/financial-services repository) tells Claude to check `get_info_from_identifiers` first. If that fails, Claude should try the alias listed in the skill's `references/sector-seeds.md` file or pass the `company_id` directly. The skill lists three common brand-to-legal-name mismatches: Together AI is "Together Computer, Inc.", Character.ai is "Character Technologies, Inc.", and Runway ML is "Runway AI, Inc."